Memory on Claude Managed Agents mounts directly onto a filesystem. Because of this design, Claude can work with its memories through the same bash and code execution capabilities that make it effective at agentic tasks. The design follows a finding that Anthropic reported: agents are most effective with memory when it builds on the tools they already use.